**Subagents and auto mode's no-verdict limit**

Auto mode's limit on responses with no safety verdict applies to subagents in Claude Code too. The limit is reached after repeated responses for which server-side classifier review returned no verdict, and the stop message for it cites the last 10 responses. A subagent that hits the limit stops before finishing. Claude then receives whatever the subagent produced up to that point, together with a note that auto mode stopped it.